**Glossary: the vocabulary of cost control on Claude Platform**

**Cost-to-intelligence frontier.** The curve along which spending more buys more capability. Because a developer picks the model, the effort level and the architecture for each request, a workload can sit almost anywhere on it.

**Free win.** A lever that lowers spend at unchanged output quality, moving a workload toward the frontier. The group holds prompt caching, token hygiene, a prompt audit against the model currently in use, and batch processing. Two caveats apply. Batch processing gives 50% off but suits only work that can wait up to 24 hours. Context editing, a token-hygiene lever, cost more than it saved on a short run that Anthropic measured and changed nothing on a long one.

**Tradeoff.** A lever that exchanges cost for intelligence. Only tradeoffs move a workload along the frontier.

**Elapsed-time clock.** A tradeoff in which the agent is told that time matters and is shown how much has passed. Runs took 7% to 47% less time in Anthropic's internal, directional tests and lost a few points of score.

**Advisor.** A second model that a lower-cost model consults when it stalls on hard decisions and nowhere else. It can help only when consulted, so price the advisor's model alone at low effort and measure the consult rate first.

**Orchestrator.** A model that divides work too large for one context window and hands the parts to lower-cost models. Advisor and orchestrator are the two shapes in which Anthropic measured a second model.

**Workspace spend limit.** The backstop behind both free wins and tradeoffs. Where an agent loop has a few very costly runs, pair it with a Claude Managed Agents session budget.